**Recording why a reply was blocked, in each SDK language**

To log which Claude Opus 5.6 replies a safety classifier halted, inspect each response that comes back, because a halt arrives as a normal Claude API response. The sign is a `stop_reason` equal to `"refusal"`. Some refusals also name a category and others don't, so the log needs to allow for a missing value. The category field is spelled differently by language:

| Where | Field |
| --- | --- |
| API response | `stop_details.category` |
| Java, PHP | `stopDetails.category` |
| C#, Go | `StopDetails.Category` |